**Q: "500K context window" doesn't mean much to me. How much actual material is that on the Claude Enterprise plan, and why would a team want it?**

A context window is the amount of material that Claude can work with at once. In its September 10, 2024 announcement of the Claude Enterprise plan, Anthropic said that the plan's expanded 500K context window is equivalent to any of the following:

- hundreds of sales transcripts
- dozens of 100+ page documents
- medium-sized codebases

As for the purpose, Anthropic said that ingesting this knowledge enables Claude to provide deep, function-specific guidance.